The DocSend connector brings Dropbox DocSend into Claude, and fundraising is among the workflows described in its Claude marketplace listing. Four fundraising activities are named there: sharing pitch decks and fundraising materials, tracking investor engagement, identifying interested investors, and preparing personalized follow-ups. The user asks Claude for these in natural language.